**Q: I heard you can get Instacart inside Claude now. Is that actually a thing?**

Yes. Instacart is listed in the Claude marketplace as a plugin, and its page at claude.com/marketplace/plugins/instacart has an "Add to Claude" button for adding it. The listing describes Instacart in one line: "Groceries and more delivered as fast as 30 minutes." That wording is the listing's own description. It says "as fast as" 30 minutes, so the figure is the quickest delivery time that the listing names and not a time it states for every order. The phrase "groceries and more" also indicates that delivery is not limited to groceries, though the tagline does not spell out what else is included.